**New to this. My boxes are all validated, so how does the text actually end up in the PDF when the form has no fillable fields?**

With the PDF skill in the research-agent demo of anthropics/claude-agent-sdk-demos, the text is added as annotations. That is Step 4, the final step of the non-fillable workflow in FORMS.md. Run this script from the directory containing FORMS.md:

```
python scripts/fill_pdf_form_with_annotations.py <input_pdf_path> <path_to_fields.json> <output_pdf_path>
```

The script takes the original PDF, the `fields.json` file that records each field's entry box and text, and a path for the result. It creates the filled-out PDF using the information in `fields.json`.